**A read-only tool that seems to be flagged as dangerous**

Yusuf builds a catalogue page for his university's Model Context Protocol (MCP) servers. It puts a red "may delete data" badge beside a course lookup tool, even though that tool is marked as changing nothing. His code filled in a default and displayed it.

The tool's `annotations` field holds `ToolAnnotations`, and here it contains only:

```json
"annotations": { "readOnlyHint": true }
```

`destructiveHint` defaults to `true`, which produced the badge. Under MCP specification version 2026-07-28, however, `destructiveHint` (may perform destructive updates) and `idempotentHint` (repeat calls add no effect) are meaningful only when `readOnlyHint == false`. For a tool whose `readOnlyHint` is `true`, neither carries any meaning.

Yusuf should check `readOnlyHint` first and ignore the other two when it is `true`. `readOnlyHint` is itself a hint, with no guarantee that it reflects what the tool does.